**I was told years ago that Claude clients only accept an API key. Is that still the whole story for Java?**

No. The authentication options for the Anthropic Java SDK also include Workload Identity Federation, which issues access tokens. `AnthropicOkHttpClient.fromEnv()` can find a credential from Workload Identity Federation or from a CLI sign-in, so you don't have to set an API key or a token through the client options.

```java
AnthropicClient client = AnthropicOkHttpClient.fromEnv();
```

To pass a credential yourself, give the `authToken()` builder method an access token, such as one that federation issues, or give `apiKey()` a Developer API key. Some credential is always required: without one, the Claude API returns a 401 error. If several are available, the SDK's credential precedence decides which one is used.